A team that starts building on the Claude API does not have to select the level of limits that applies to it. Its organization is assigned a level automatically and can later advance to a higher one. These levels are called usage tiers, and each one comes with a maximum monthly cost and maximum per-minute request and token counts.